A deciding call does not have to carry a full policy manual or any lookup tools if other calls have already done the legwork. It can work from three things: condensed decision rules as the system prompt, a user message with the claim summary and the gathered findings, and a tool list restricted to final actions such as `approve_claim`, `refer_to_siu` and `route_to_supervisor`. The rules instruct it to take exactly one of those actions. In the Claude Cookbook's "Cost Optimization on the Claude API" (August 9, 2026), this short-context role in the decomposed claims agent is filled by the Sonnet orchestrator.